**The secure sign-in form**

The secure sign-in form is a form that Claude can show in Claude Desktop, on the computer where Chrome is open, when a Claude in Chrome task requires signing in. The user first checks that it names the expected site, then enters a password or one-time code, and the browser fills it in. Support for PINs and API keys is rolling out gradually. The form works in chats and Claude Cowork tasks while Claude Desktop is open on macOS or Windows. Some organizations, including those that have enabled HIPAA, don't have it.